Developers at a robotics company want to load a very large codebase into one session. Their administrator has confirmed that the company's deployment of `claude-sonnet-5` accepts 1M-token context, but the model menu offers no such choice.

In Claude Desktop on 3P, two boolean attributes of an `inferenceModels` entry handle this. `supports1m` adds a 1M-context variant of the model to the picker, and it should be set only if the deployment accepts 1M-token context for that model. `prefer1m` shows one option for the model and requests 1M from the provider. It does nothing unless the entry offers 1M, so it cannot stand in for `supports1m`.

To give developers a single 1M option for this model, the administrator sets both:

```json
[{"name": "claude-sonnet-5", "supports1m": true, "prefer1m": true}]
```